**Is it true that Claude's Engineering plugin can turn the team's recent work into something for our standup?**

True, according to the plugin's listing in the Claude plugin marketplace, which includes "Standup Summary" among the things Engineering can be used for. The example prompt shown is:

"Summarize our team's recent commits and PRs into a standup update"

PRs here are pull requests. The prompt takes the team's recent commits and pull requests as its input and asks for a standup update as the output. Standups are the first of five workflows the listing names, followed by code review, architecture decisions, incident response, and technical documentation.